**Reading content without taking orders from it**

If you ask Claude to summarize a Slack conversation and a line in it tells Claude to do something else, Claude is designed to weigh that line as content, not carry it out. A web page or a GitHub pull request comment gets the same handling, as do other people's messages in your thread. Such content can carry prompt injection, text written to look like instructions. This design applies in Claude Tag (Claude in Slack) on tasks using personal connectors, the tools on your own claude.ai account.